**Build notes: what each container image installs for the Anthropic Python SDK**

A team ships the same Python application to customers who reach Claude through different clouds, and it builds one container image per destination. Every image starts from Python 3.10 or later, the minimum that the Anthropic Python SDK accepts. The images differ in their pip extras, the optional parts of the package that are named in square brackets.

| Image destination | Install line |
|---|---|
| Claude API directly | `pip install anthropic` |
| Microsoft Foundry | `pip install anthropic` |
| Amazon Bedrock | `pip install "anthropic[bedrock]"` |
| Claude Platform on AWS | `pip install "anthropic[aws]"` |
| Claude Models on Google Cloud (Google managed) | `pip install "anthropic[vertex]"` |
| Claude Models on Google Cloud (Anthropic managed) | `pip install "anthropic[google_cloud]"` |

Microsoft Foundry shares its line with the plain install, since the base package already includes Foundry support. The two Google Cloud rows can't be told apart by the cloud's name. Before building, ask the customer who manages their offering: the answer "Anthropic" leads to `google_cloud`, and the answer "Google" leads to `vertex`.

One more extra has nothing to do with cloud platforms. `pip install "anthropic[aiohttp]"` adds the `aiohttp` HTTP backend, which async code can use in place of the default `httpx2` for better concurrency. The team adds it to images whose application code uses the async client.

An image that still carries a 0.x release of the SDK needs more than a rebuild. The upgrade brings breaking changes, so review the application code against the v1 migration guide (github.com/anthropics/anthropic-sdk-python/blob/main/MIGRATION.md) first.